chart_01 in the chart list of Anthropic's initiating-coverage skill (equity-research plugin, anthropics/financial-services repository) is Stock Price Performance. It is a line chart that tracks the company's stock price over 12-24 months and plots it against a market index. It is the single chart in the Investment Summary group of required charts in Task 4, and it is used on page 1 of the final report.